**`tool_use` and `tool_result` blocks in one assistant message**

`tool_use` and `tool_result` are content block types in the Compliance API's Get chat messages response. A single assistant message's `content` can hold a `tool_use` block, its matching `tool_result`, and a final `text` block. The result's `tool_use_id` equals the call's `id`. The `input` is a JSON-encoded string, and `integration_name` and `mcp_server_url` name the integration and MCP server providing the tool.

```json
"content": [
  {
    "type": "tool_use",
    "id": "toolu_01Abc",
    "name": "search_tickets",
    "input": "{\"query\":\"dashboard\",\"status\":\"open\"}",
    "truncated": false,
    "integration_name": "Example Integration",
    "mcp_server_url": "https://mcp.example.com"
  },
  {
    "type": "tool_result",
    "tool_use_id": "toolu_01Abc",
    "name": "search_tickets",
    "is_error": false,
    "integration_name": "Example Integration",
    "mcp_server_url": "https://mcp.example.com",
    "content": [
      {
        "type": "text",
        "text": "2 open tickets: #1042 Dashboard loads slowly; #1057 Export button missing"
      }
    ],
    "truncated": false
  },
  {
    "type": "text",
    "text": "There are two open tickets: one about slow loading and one about a missing export button.",
    "truncated": false,
    "thinking_redacted": false,
    "added_as_context": false
  }
]
```